**Can I stop employees from using Claude on their phones with their work accounts? And would that cut off their laptops too?**

Yes to the first, no to the second. The Mobile app restriction setting controls whether members of your organization can use Claude Mobile apps and Claude in mobile browsers with their work account. Mobile browsers means browsers on phones and tablets. Claude Desktop and Claude in a computer's browser aren't affected.

Owners, Primary Owners, and users in custom roles with Owner access can change the setting. It is available on Team and Enterprise plans. Restricting by role, so that only some people are blocked, is available only on Enterprise plans.